A gardener just starting out has no customer reviews yet and hasn't settled his prices. He is afraid that a tool writing his web page will pad it with glowing testimonials or figures he never quoted, which clients might then hold him to.

WeInc's listing for Instant Website, its plugin in the Claude marketplace that builds a business site from what the user tells Claude, addresses this directly. It says the page shows only what the user told Claude: "Nothing is made up to fill gaps: no invented reviews, prices, phone numbers or opening hours." By WeInc's account, if the gardener gives no prices, none appear. Once he has decided on them, he can ask Claude to add them to the site.